**Glossary for prompt-cost analysis on Claude Platform**

The terms below come up when a team uses an eval to reduce the cost of a Claude-powered app at equal or better quality.

**Marker.** A recognizable trace in a transcript that an instruction was followed, such as a narration phrase or a write to a plan file.

**Corrected engagement count.** The number of times a marker appears in transcripts, minus the times it appears in the prompt itself. Without the subtraction, the prompt's static wording gets credited to the model as behavior.

**Dead weight.** Prompt text whose corrected count is near zero, which shows that the model ignores it. While cached, this text costs almost nothing, so deleting it does not reduce cost.

**Token mass.** The tokens that a prompt edit adds to each request. A standing directive travels with every request, so it has to save more than its own mass costs, priced at the real cache-adjusted rate. That rate has to be worked out for the model in use, since cache-read prices differ by model. One measured directive of 650 characters changed behavior exactly as predicted and still only tied on cost, because its per-request mass canceled what it saved.

**Quality gate.** The quality criterion that a cheaper configuration must hold in order to be accepted.

**Metric-relative tie.** A tie that exists on one measure and not necessarily on others. In a measured ablation comparing a prompt with and without a forced-reasoning block, the two variants tied exactly on the held quality gate, yet the partial-credit diagnostic moved. The word "tied" therefore needs the name of the metric attached to it.